**Glossary of measurement terms for iterating on a Claude app's eval**

These terms come up in an eval hill-climb, the loop of changing a Claude-powered app and rerunning a fixed set of cases.

**Pass and rep.** A pass runs every case once; reps are repeated passes.

**Wall-clock duration.** The elapsed time of a pass. It is obtained by timing an actual end-to-end run and scaling, never by estimation.

**Discriminating cases.** The top K cases when all are ranked by cross-rep variance in the baseline run. A loop may be trimmed to them to save money, provided it ends by running the complete set on the baseline and on the winner.

**`latency_s`.** A per-row field in `results.jsonl`. Under a latency goal it holds the task's value on whichever wait was chosen: seconds for the entire task when the target is time to finish, or the first call's value when the target is a first-token metric. The runner scaffold's version omits retry waits and failed attempts. Where retries may explain the slow tail, log those separately.

**Chosen percentile.** The statistic on which configurations are compared for latency. You calculate it from `results.jsonl`, because the latency column in the report is a mean.

**Interleaving.** Mixing the runs of the configurations under comparison instead of finishing one before starting the other. It is one of the latency noise rules, alongside a fixed measuring client and path, and three full passes for both the configuration you keep and the baseline it is compared with.

**"Can't tell."** The verdict to report, in those terms, when a latency comparison is inconclusive.